**Finding the IDs of files a Skill created**

To download documents made by an Agent Skill, which runs through the code execution tool in the Claude Messages API, you first have to locate their identifiers in the response. They sit nested inside code-execution tool result blocks. In Python, walk `response.content`, check the type at two levels, and read `file_id` from the innermost entries:

```python
ids = []
for item in response.content:
    if (item.type == "bash_code_execution_tool_result"
            and item.content.type == "bash_code_execution_result"):
        for file in item.content.content:
            ids.append(file.file_id)
```

Each `file` in the inner loop is a `bash_code_execution_output` block. The outer block to look for has the type `bash_code_execution_tool_result`.